The Claude Max plan has three usage limits: a five-hour limit, a weekly limit that applies across all models, and a separate weekly limit for Fable. Additional limits may apply to manage capacity and ensure fair access for all users. Anthropic may, at its discretion, limit usage in other ways, such as weekly and monthly caps or limits on model and feature usage. Uninterrupted service is not guaranteed.